# Deck conventions in the pptx-author skill

The pptx-author skill belongs to the market-researcher agent plugin in Anthropic's financial-services repository. It directs Claude to write PowerPoint decks as files during headless runs, and it sets rules for what those decks contain. The rules mirror those of the `pitch-deck` skill, which works in live Office.

The first convention concerns structure. Each slide carries one idea, and the skill divides the work between the two parts of the slide: "Title states the takeaway; body supports it."

A second convention concerns evidence. Every number in the deck must trace to the model, meaning the financial model behind the analysis. When a figure is drawn from `./out/model.xlsx`, Claude is told to add a footnote naming the sheet and the cell it came from.

Charts are tied to the model as well, under a stated condition. Where fidelity matters, the skill prefers that Claude render the chart from the model as a PNG image and embed it, instead of building a native pptx chart. This is a preference that applies when fidelity is a concern, and the skill does not forbid native charts in general.

Another convention limits what happens to the finished deck. Headed "No external sends," it states that the skill writes a file and that it never emails or uploads.